**Q&A: Claude Opus 5.6 said the gearbox simulation would be quick. Quick for whom?**

A mechanical engineering lead asked Claude Opus 5.6, through the Claude API, how long it would take to produce a simulation of a gearbox. The answer was far shorter than the team expected, and it included a remark about the model's own speed.

*Can the model do this job at all?* Yes. Claude Opus 5.6 writes code to build simulations, 3D scenes, and animated explainers, and it can reason about how physical parts fit and work together.

*Why was the estimate so short?* When you hand Claude Opus 5.6 a task, its estimate usually assumes that the model is the one doing the work. Its plans might also omit timelines and waiting periods, such as those of a rollout. If the lead wants a schedule for the team, the prompt should ask for a timeline and say who will do the work: "Give me a timeline, assuming our two engineers build this."

*Where did the remark about speed come from?* The API adds a short note to the system prompt that gives Claude Opus 5.6 its approximate writing speed, and the model bases rough time estimates on it. The model might mention that speed or repeat the note.

*We sent no system prompt. Does the note still apply?* It does. Claude Opus 5.6 receives the note whether or not the request has a system prompt.

*Can we disable it?* No request parameter switches it off.

*Do we pay for it?* The note's text isn't billed. It does count toward the context window and toward any task budget.